A clinic's practice administrator has a list of twenty chores and no idea which to hand to an AI first. For people starting with Claude Cowork, Austin Lau of Anthropic published a checklist on June 3, 2026, called the five ingredients of a Claude Cowork-shaped task:

1. More than one thing goes in.
2. A file comes out.
3. You'll do it again.
4. You already know what good looks like.
5. The middle is the boring part.

Lau says a task doesn't need all five criteria, but a good candidate hits a few. The administrator can run each chore through the list and start with those that match several items, such as a recurring report compiled from multiple files whose format she already knows well.